`GET /v1/compliance/activities`, the Activity Feed request on Claude Platform on AWS, doubles as a status check for the Compliance API. Any list in the response, including one with no entries, means the Compliance API is on, though an event can take up to 2 business days to appear. A 400 error reading `Compliance API is not enabled for this organization` means it is off.